"Not overly rigid" is a check for exact-match and substring graders in the audit checklist of Anthropic's eval-audit-and-sweep skill. It looks for false negatives, meaning correct answers scored as wrong, caused by trivial surface differences: whitespace, casing, boolean or numeric formatting (`4` vs `4.0`), markdown fences, units, thousands separators, or a full sentence wrapped around the answer. The checklist says re-audits of public benchmarks have moved reported accuracies by tens of points once grading rigidity was relaxed. It recommends normalising both sides before comparing, or accepting any of a small set of equivalent forms.